**`thinking_mode_enabled` update (Compliance API)**

`thinking_mode_enabled` identifies an entry in the `updates` array of a `claude_user_settings_updated` activity from the Claude Compliance API (`GET /v1/compliance/activities`). It records a change to the user's thinking mode setting. The optional `current_value` and `previous_value` are not booleans; each is `"adaptive"`, `"extended"`, `"off"`, `"unspecified"` or null. Thinking mode is not on the list of settings whose changes are recorded, although older events may list settings beyond that list.

```json
{
  "type": "thinking_mode_enabled",
  "previous_value": "off",
  "current_value": "adaptive"
}
```